**Desk mode and bench mode in a lab assistant**

Chemistry students use a Claude Opus 5.5 lab assistant in two ways: planning at a desk with rare breaks, and working at the bench, where every message follows a long step. Each needs its own prompt cache strategy, and the guidance is the same for Claude Sonnet 5.5.

Desk sessions suit the 5-minute cache kept warm by keep-alive requests (replays of the previous request), provided only 1 or 2 gaps in 20 last 5 minutes to an hour and none exceeds about half an hour. At default effort this measured 8% to 13% cheaper than the 1-hour duration on Opus 5.5, and 8% to 16% on Sonnet 5.5.

Bench sessions, with a pause over 5 minutes before every turn and few over an hour, suit the 1-hour duration. Keep-alive requests cost a few percent more at 6-minute pauses and over 50% more at 45-minute pauses.